# Pull request comments: logging around Claude API calls in TypeScript

The change under review logs calls made with the Anthropic TypeScript SDK (`@anthropic-ai/sdk`). `params` holds Messages request parameters.

```typescript
try {
  const message = await client.messages.create(params);
  console.log(message._request_id);                       // A

  const streamed = await client.messages.stream(params).finalMessage();
  console.log(streamed._request_id);                      // B
} catch (err) {
  if (err instanceof Anthropic.APIError) {                // C
    console.log(err.status, err.headers.get("retry-after")); // D
  }
}
```

**Line A: approved.** Most methods, `client.messages.create()` among them, return an object whose `_request_id` is copied from the `request-id` response header. The value looks like `req_018EeWyXxfu5pfWkrYcMdjWG`, and Anthropic asks for it when a request is reported. Keep reading it from the top-level object, because nested objects do not carry it.

**Line B: logs nothing useful.** Messages built from a stream have no `_request_id`. Hold on to the stream object and ask it instead, once `finalMessage()` has been awaited or from within a `text` event handler:

```typescript
const stream = client.messages.stream(params);
await stream.finalMessage();
console.log(stream.request_id);
```

**Line C: swallows SDK failures.** Subclasses of `Anthropic.APIError` cover failed connections and 4xx or 5xx responses. When the SDK itself fails, for example by refusing a long non-streaming request, it throws `AnthropicError`. That class is the parent of `APIError`, so the `instanceof` test is false and the error disappears unlogged. Add an `else` branch that rethrows.

**Line D: can crash the handler.** `status` and `headers` describe the response, and both are `undefined` when there was none, as with a connection that never opened. Write `err.headers?.get("retry-after")`.